To count how many of its agent's actions went ahead, waited or were blocked, a greenhouse-automation company searches the later tool results for error wording. The counts drift, and the matching code is fragile.

Claude Managed Agents reports the outcome on the tool-use event itself. The `evaluated_permission` field holds the result of the permission check as `"allow"`, `"ask"` or `"deny"`. It appears under any permission policy, on `agent.tool_use`, `agent.mcp_tool_use` and `agent.custom_tool_use` events. There is one exception: some `agent.custom_tool_use` events don't have the field, so the tally needs a bucket for a missing value. In Python, with each event parsed into a dict:

```python
from collections import Counter

TOOL_EVENTS = {"agent.tool_use", "agent.mcp_tool_use", "agent.custom_tool_use"}

def tally(events):
    return Counter(
        event.get("evaluated_permission", "absent")
        for event in events
        if event["type"] in TOOL_EVENTS
    )
```